**When a server breaks its own `outputSchema`**

An MCP (Model Context Protocol) tool can declare an `outputSchema` describing its structured result, and the Rust client from the MCP "Build an MCP client" tutorial validates results against it. A server can fall short in two ways. Returning no structured content at all yields `Tool ... declares an output schema but returned no structured content`. Returning structured content that fails the schema yields `Structured content from tool ... does not match its output schema`.